Step 2 of the Clinical Trial Initialization Skill in Anthropic's anthropics/healthcare repository asks for five items when the intervention is a medical device. Device Name is the official or working name. Device Description is a brief technical account, 2-3 sentences long, of what the device is and how it works. Intended Use is the medical indication, condition or procedure. Target Population is who will use or benefit from it, such as patients, specific age groups or a disease stage. Special Considerations covers unique features, novel technology or clinical concerns.